**`claude mcp get` hides the header values and most of the URL for the servers we push to users. So a secret in there is safe from them?**

No, that masking affects only what Claude Code displays. For a server provided through the `managedMcpServers` managed setting (v2.1.259 or later), `claude mcp get` and `/mcp` shorten the URL to its host, for example `https://mcp.example.com/…`. `claude mcp get` also lists header names with their values left off.

The values remain in the managed settings, and anyone who can read those settings on the machine, including the user, can see them. Put only a credential issued for that whole audience in `headers`, or omit `headers` so each user signs in with OAuth.